**Q: Two kinds of work land on my desk: detailed specs for hard systems, and tangled requests where nobody knows the next step. Which one suits Claude Fable 5?**

Both are areas where Claude Fable 5 improves on Claude Opus 4.8.

For the detailed specs, the gain is first-shot correctness, or getting it right on the first attempt. This applies to complex problems that are well specified. Early testers reported single-pass implementations of systems that had previously taken days of iteration.

For the tangled requests, the gain is in navigating ambiguity. Claude Fable 5 performs well when you give it a complex, multithreaded request and ask it to determine the next steps. On ambiguous tasks it can overplan, so tell it to act once it has enough information.